**If conversations can move from Claude Fable 5 to Claude Fable 5.2 with reasoning intact, the reverse must work too, right?**

It only works one way. Claude Fable 5.2 reads the thinking blocks that Claude Fable 5 wrote, so a conversation going from `claude-fable-5` to `claude-fable-5-2` keeps its earlier reasoning. Claude Fable 5 can't read Claude Fable 5.2's thinking blocks, so a rollback mid-conversation continues without them. Claude Opus 5.5 has the same limit: if a router or fallback moves a conversation there from Claude Fable 5.2, the turns after the switch run without Claude Fable 5.2's thinking blocks. The request still succeeds, because the API drops the unreadable blocks.